The grow-pipeline skill in Anthropic's small-business plugin breaks the owner's consent into four separate decisions: the prospect list, the outreach copy, the send, and the write to the CRM. Its instruction to Claude reads, "Do not treat one approval as approval for the chain." An owner who signs off on the list has therefore not yet agreed to the messages, to sending them, or to logging anything in the CRM.